`traceparent` is one of the headers in which the Anthropic SDK passes OpenTelemetry trace context to the Claude API with each request. The SDK writes these headers through the propagator that your application has registered. A propagator that also writes baggage (key-value pairs in the W3C `baggage` header) causes the SDK to send that baggage too. Registering the W3C trace context propagator alone sends trace context with no baggage, and registering it is also the fix when `traceparent` is absent from SDK requests.